**Three ways to limit what enters the context**

The context is the material a model has in front of it during a request, and both tool definitions and tool results can fill it. Three programs in the Building blocks code-along, part of Anthropic's `anthropics/cwc-workshops` repository, show Claude developer platform features that each hold back a different kind of material.

*Tool definitions.* The tool search tool handles large catalogs. A tool marked `defer_loading: True` starts outside Claude's context. Claude searches the catalog, the matching definitions load, and Claude calls the right tool. The program `03_tool_search.py` defers sixty admin tools, so Claude begins with none of the sixty. The Building blocks README lists tool search as generally available for catalogs up to 10,000 tools.

*Intermediate results.* Programmatic tool calling handles repeated calls. The developer marks one of their own tools with `allowed_callers`, and Claude writes one piece of Python that calls it many times from the sandbox instead of making a trip through the model per call. The developer's process still receives ordinary `tool_use` blocks, many at once, but the model sees only what the script prints. In `02_programmatic_tools.py`, the script calls `vehicle_route_get` forty times. With `FROM_CODE = False` the answer is the same, and all forty results land in the context.

*Old results.* Context editing handles long conversations by dropping old tool results server-side once the conversation gets long. The README lists it as a beta, `context-management-2025-06-27`, and `06_memory.py` enables it in the same request that carries the memory tool.

The three act at different moments. Tool search controls which definitions enter the context, programmatic tool calling keeps raw results from entering, and context editing removes results that entered earlier.